A `--debug` trace from the `ant` CLI, the terminal client for the Claude API, spans four pieces of the exchange: the request headers, the request body, the response headers and the response body. An HTTP message consists of headers, which are `Name: value` lines, and a body, which carries the payload, and the flag prints both parts in each direction to stderr. API keys are redacted.

```bash
ant --debug beta:agents retrieve --agent-id agent_01...
```

This example retrieves an agent, which is a beta resource.